**Sectioning and Voting Compared**

Parallelization means running several AI model calls or agents at the same time. Anthropic's guide "Building Effective AI Agents" gives examples of two approaches to it, sectioning and voting.

| | Sectioning | Voting |
|---|---|---|
| How the examples divide work | Each call takes a different part of the job | Several prompts examine the same material |
| First example | Guardrails in which one model processes user queries while another screens for inappropriate content | Reviewing code for vulnerabilities with several different prompts |
| Second example | Automated evaluations in which each call evaluates a different aspect of model performance | Evaluating content appropriateness with multiple prompts, using different vote thresholds to balance false positives and false negatives |

The two approaches can be read against the guide's two reasons for parallelizing. One reason is speed, which applies when divided subtasks can be processed simultaneously. The other is confidence, which applies when multiple perspectives are needed for a higher-confidence result.

The sectioning examples also reflect a general observation in the guide, which is stated about AI models broadly and not about a particular model. On complex tasks that involve multiple considerations, it says, models generally perform better when a separate call handles each consideration, because every aspect then receives focused attention. An evaluation suite that gives each aspect of performance its own call applies that idea directly.

Both approaches share the advantages that the guide credits to parallel work over sequential processing, namely reduced overall runtime and comprehensive coverage of the problem space. The guide adds that each agent can independently produce results within the workload, such as invoking tools or updating different data stores.